The general counsel of a logistics company already has a negotiation playbook saved as a document and has no wish to retype it from memory during setup. With Anthropic's commercial-legal plugin (repository anthropics/claude-for-legal), he should not have to. Its cold-start-interview skill, which interviews a team and writes its practice profile, tells Claude to assume the answer exists somewhere. When a question concerns something probably already written down, such as a company description, playbook, escalation matrix, style guide, handbook, jurisdiction list or matter portfolio, Claude asks for a link or a paste before asking him to type it. The default request for anything longer than a sentence is "Paste a link or a doc, or give me the short version." The skill's reasoning is that an interviewer who makes people re-type what they have already written has failed the first job of an interviewer.